`anthropics/anthropic-sdk-php` and `anthropics/anthropic-sdk-csharp` are the GitHub repositories of two Claude Platform client SDKs (software development kits). The first holds the PHP SDK, which Anthropic launched in beta on August 27, 2025. The second holds the C# SDK, whose beta launch followed on September 8, 2025. PHP therefore came first, and both SDKs carried beta status at launch.